**Context editing: repeated edits versus new edits**

Context editing behaves in two distinct ways on a request that resumes a paused turn under Resumable Messages, a Claude API beta enabled with the `resumption-2026-10-08` header. Earlier edits are repeated: a request that carries an `available` token, the resumption token whose `type` is `available`, applies them again. New edits are restricted: the request makes them only after a server tool result. Until such a result appears, the request adds no edits beyond the earlier ones.